**If we pull Anthropic's read-only permissions out of our cloud, the link dies with them, right?**

No. The link and the verification access are separate things. Verification access is what your cloud admin granted while linking the account in Anthropic's Verification Portal, such as the `AnthropicVerification` role on AWS or the Reader role on an Azure subscription. Remove it and the cloud account remains linked.

What you lose depends on the cloud. With an AWS account or a Google Cloud project, refreshing the linked account is off the table until the access is granted again. If ending the link is your real goal, ask your Anthropic account team or Anthropic support to unlink the account.